**Q: We've got machines streaming data into IronFlock, and I'd love to just ask questions about it in plain English instead of digging through everything myself. What can Claude actually look into with the IronFlock connector?**

The IronFlock connector, listed in the Claude marketplace, covers three kinds of investigation. First, you can browse what you have: industrial projects, the machines connected to them, and IoT devices. Second, you can analyze machine telemetry (the readings machines report), production data and operational KPIs (key performance indicators) by asking in natural language. Third, you can query project databases, dig into anomalies and pinpoint operational issues. The connector's tool list includes `execute_sql`. You need an IronFlock account and API key to use any of this.